At Step 6, the `trade-study-report` skill in the Claude for Manufacturing plugin has Claude write the decision memo, the document that defends the chosen design option in review. The memo has five parts: the recommendation, the reasoning behind it, the finding from the sensitivity analysis of the criterion weights, the options that were ruled out and why, and the residual risks in the recommended option.